A developer at an education nonprofit is writing a checker for lesson files and needs the full list of elements a page may contain.

For `lesson.json` in the `k12-lesson-plan-creation` skill of Anthropic's anthropics/k12-teacher-skills repository, the schema lists these block types: `from_shared`, `paragraph`, `labeled`, `callout`, `h2` and `h3`, `list`, `phase_header`, `cards`, `table` and `data_table`, `fill_table`, `number_line`, `source_card`, `answer_box`, `page_break`, `group` and `columns`. A `from_shared` block pulls in content registered once in the `shared` registry.

A `callout` also takes a `kind`, one of four values: `special`, `student-task`, `teacher-note` or `student-note`. Its shape in the schema is:

```
{type: callout, kind: special|student-task|teacher-note|student-note, label, text}
```

Her checker can compare each block's `type`, and each callout's `kind`, against these lists.